The Clerq MCP accepts two kinds of query when searching for patents. One is natural language, meaning a request written in ordinary words. The other is a patent number. This plugin, listed in the Claude marketplace on claude.com, lets users search with either form of input.